`report-definitions.md` is the fallback location for report definitions in the report-builder skill of Anthropic's small-business plugin. Definitions normally go in the skill's `saved_reports.md`, but in an installed runtime the skill folder is often read-only, so appending there fails. The skill then has Claude write `report-definitions.md` in the working directory and tell the owner where it went and what to do with it: "Saved the definition to report-definitions.md in this folder. Keep that file with your reports — drop it back in the chat next time and I'll rerun this without asking you anything."